`recording.started` is the Zoom WebSocket event triggered when cloud recording starts. The WebSockets event reference in the partner-built Zoom plugin, part of Anthropic's knowledge-work-plugins repository, shows a sample whose `payload.object` has six fields: `id`, `uuid`, `host_id`, `topic`, `start_time` and `recording_start`.

```json
{
  "event": "recording.started",
  "payload": {
    "account_id": "abcD3ojkdbjfg",
    "object": {
      "id": 1234567890,
      "uuid": "abcdefgh-1234-5678-abcd-1234567890ab",
      "host_id": "xyz789",
      "topic": "Weekly Team Sync",
      "start_time": "2024-01-25T10:00:00Z",
      "recording_start": "2024-01-25T10:01:00Z"
    }
  }
}
```